**The `onHas...RightsNotification` callbacks in the Zoom Windows Meeting SDK**

`IMeetingBOControllerEvent` hands out breakout room roles through five callbacks: `onHasCreatorRightsNotification(IBOCreator*)`, `onHasAdminRightsNotification(IBOAdmin*)`, `onHasAttendeeRightsNotification(IBOAttendee*)`, `onHasDataHelperRightsNotification(IBOData*)` and `onHasAssistantRightsNotification(IBOAssistant*)`. Each passes a pointer to the role's interface. The example listener in the partner-built Zoom plugin, in Anthropic's knowledge-work-plugins repository, stores the pointer on receipt and offers it through an accessor method:

```cpp
void onHasCreatorRightsNotification(IBOCreator* pCreatorObj) override {
    std::cout << "[BO] Received CREATOR role" << std::endl;
    m_boCreator = pCreatorObj;
}

IBOCreator* GetCreator() { return m_boCreator; }
```